`client.organization.rate_limits.list()` in the Anthropic Python SDK lists the organization's rate limits through the Rate Limits API, which requires Admin API credentials. Iterating the result fetches more pages automatically. Each entry has `group.type`, a `models` field that may be null, and a `limits` list whose items have `type` and `value`.

```python
client = anthropic.Anthropic()

rate_limits = client.organization.rate_limits.list()

# Automatically fetches more pages as needed.
for entry in rate_limits:
    models = f" ({', '.join(entry.models)})" if entry.models else ""
    print(f"{entry.group.type}{models}")
    for limit in entry.limits:
        print(f"  {limit.type}: {limit.value}")
```